**Questions and answers: listing a plugin in Anthropic's directory for Claude**

*What is the directory?*
It is the catalog inside Claude where people find and add plugins and connectors, located at claude.ai/directory. A plugin is a package that brings a product or workflow into Claude. A connector points at an MCP server, built and hosted by the developer, through which Claude reaches that developer's product or data.

*Who can add my plugin once it is listed?*
People on the Free, Pro, Max, Ultra, Team, and Enterprise plans can add it on claude.ai.

*Must I join a partner program before submitting?*
No. There is no partner program to apply to first. When the plugin is ready, you submit it.

*Does a submission go live right away?*
It is listed only after a check. Anthropic checks every submission before it appears in the directory.

*My plugin already references my MCP server. Is submitting the plugin enough?*
Submit the server too. Publishing covers the plugin and, separately, its MCP server as a connector, and the reference inside the plugin does not replace the connector submission.

*What if my plugin has no MCP server?*
Then there is no server to submit as a connector. A connector belongs in a plugin when Claude needs access to your product or data, so a plugin that only teaches workflows through skills can do without one.

*Is publishing finished once the listing appears?*
Maintaining the listing is part of publishing, so the work continues after it goes up.